**Q: Perfect score on our "knows when to search" test, which surprised me. Every case is a question that needs a lookup. Can I trust it? The agent runs on the Claude API.**

Not yet. With only lookup-required cases, an agent that searches on every single request also scores perfectly, so the result cannot separate good judgment from a blanket habit. The missing half is a set of cases where searching is the wrong move and the agent passes by not doing it, such as a request to reword a sentence the user just supplied. With both kinds present, an always-search policy loses points. Add them before tuning anything, because optimizing against a one-sided eval produces one-sided behavior.